Tomasz manages operations at a logistics firm and wants a mockup of a shipment-tracking screen. He has never used a design tool and doesn't know what order to do things in.

Claude Design pairs a conversation with a canvas, the area beside the chat where Claude generates a working design. The typical sequence has seven steps:

1. Start a design from a conversation or the "Artifacts" tab.
2. Attach or import the design system Claude should build with.
3. Add context, such as screenshots or a codebase.
4. Describe what to build.
5. Review what appears on the canvas.
6. Refine it through chat, direct canvas edits or inline comments.
7. Export or share the finished result.

For Tomasz, step three means uploading screenshots of the current tracking tool, and step four means describing the screen his dispatchers need.